Procurement at a hotel group has opened two tickets, expecting one agreement for each of the two Anthropic offerings that the company was approved for. The developer behind a Claude tool that drafts housekeeping schedules also proposes accepting now and backing out later if anything surprises them.

Both assumptions need correcting. On Claude Platform, a single set of terms covers Enterprise Frontier Safeguards (EFS, in beta) and Enterprise Data Controls, so there is one acceptance. The company can't undo that acceptance itself. The order to follow in the Verification Portal is:

1. Read what getting access changes for the company's linked organizations.
2. Confirm the program requirements.
3. Accept the terms.

The program requirements can take time to meet, so a company that plans to accept should start preparing for them while its application is still in review.